A product team may need to decide where to stand apart from rivals and where simply to reach parity with them. It may also need battle cards for sales, materials for a board or investors, or input for strategy and feature prioritization. All of these needs appear as intended uses of competitive-brief, a skill in the product-management plugin from Anthropic's anthropics/knowledge-work-plugins repository.